An extractor subagent finishes a JSON file, and the lead agent asks a verifier to "check the file that was just extracted." That brief lacks what the verifier needs, because the verifier never saw the exchange in which the path came up. The file is reachable on the container's filesystem, which all agents in a Claude Managed Agents (beta) multiagent session share. Conversation history, however, is isolated per thread, the event stream in which each agent runs. The lead must put input and output file paths in every task it delegates.